Archiving one thread of a session in the Claude Platform's beta Bedrock API takes two identifiers and a `POST`: `POST /anthropic/v1/sessions/{session_id}/threads/{thread_id}/archive`, called Archive Session Thread. Fetching that thread also needs both identifiers, through `GET /anthropic/v1/sessions/{session_id}/threads/{thread_id}` (Get Session Thread). Seeing which threads a session has requires only the session's identifier, with `GET /anthropic/v1/sessions/{session_id}/threads` (List Session Threads).